**Narrowing web search results by domain (Python Agent SDK)**

A web search made through the Claude Agent SDK for Python can be limited to chosen sites or can keep certain sites out. Restricting results to a set of domains is the job of the `allowed_domains` list, and excluding a set of domains is the job of the `blocked_domains` list. Both are optional inputs of the built-in `WebSearch` tool and sit beside the `query` string that holds the search terms. This input returns results from one domain only:

```python
{
    "query": "asyncio event loop",
    "allowed_domains": ["docs.python.org"],
}
```